A data engineer at a clinical lab heard that his company's new health-data setting for Claude went live on Monday. He assumed he could now run coding jobs in the cloud and schedule overnight tasks there, but nothing new had been switched on for him.

That is expected with the unified HIPAA configuration on Claude Enterprise. Applying it doesn't turn on Claude Code cloud sessions, cloud scheduled tasks, or Remote Control. The lab's Business Associate Agreement (BAA) with Anthropic covers each of those three features only when two things are true: the unified HIPAA configuration is applied, and an Owner of the organization has that feature turned on. The engineer should ask an Owner to enable what his team needs. Cloud sessions and Remote Control are turned on at least 1 hour after the configuration is applied.